**If my Python app builds a message thread helper the moment a chat window opens, does the server's expiry clock start before the user has typed anything?**

No. In the Anthropic Python SDK, `client.beta.messages.thread(...)` only constructs a local helper object and sends nothing to the Messages API, so no server-side thread exists yet. The thread (a beta feature that stores the conversation briefly on the server) is created by the first `thread.send(...)`, and each later `send` continues it. The 5-minute expiry is counted from the thread's last request.

```python
import anthropic

client = anthropic.Anthropic()
thread = client.beta.messages.thread(model="claude-opus-5-6", max_tokens=16000)  # no request

thread.send({"role": "user", "content": "My parcel is late."})  # creates the thread
thread.send({"role": "user", "content": "Can I get a refund?"})  # continues it
```